**Several computer actions in one response: run them concurrently?**

A Claude API response using `computer_toolset_20260801` gave me a click, some typing and a key press together. Can I fire them off in parallel? And if one breaks, should I carry on with the rest?

**Answer:** No on both counts. Several computer actions in one turn form a batch action. Run them in the order they appear, and stop executing after the first failure. The later actions were planned on the assumption that the earlier ones succeeded: in your example, the typing assumes the click worked. The skipped calls still need error results. If your loop can run only one action per round trip, set `disable_parallel_tool_use` to `true` in `tool_choice`, which limits each turn to at most one member `tool_use` block.